"Switch to a new model once it matches the current one on evals" is a practice in Anthropic's guide "The AI investment firm," where evals are scored tests built from a team's real work. When a new model is released, firms run the same evals and compare its work with the current model's. If the scores hold, they upgrade. If the scores drop, they adjust the instructions and skills (written methods Claude follows) and test again until the new model meets or exceeds its predecessor's performance.